Anthropic's Partner Marketing team built self-serve event enablement for Sales. According to the company's January 26, 2026 article on how its marketers build with Claude, this reduced time spent on trade show prep by 40%. Partner Marketing was one of five teams that Anthropic named to show that growth marketer Austin Lau was not the only marketer there building with Claude.